A junior designer who joined a banking team prefers white space and is puzzled when colleagues want company slides packed edge to edge. The fsi-strip-profile skill, in the investment-banking plugin of Anthropic's anthropics/financial-services repository, takes the bankers' side for strip profiles, the company profiles that go into pitch books and client presentations. It states: "The #1 goal is MAXIMUM information density." Its reason is the reader: a busy executive should understand the entire company story in 30 seconds. To meet that test, the skill says to fill every quadrant, meaning each of the four boxes on the slide, to capacity. When the designer works with this skill, a half-empty box counts as something to fix by adding content.